**Code review: tool list and environment for a Claude Agent SDK (TypeScript) assistant**

The pull request describes an agent that edits code, asks the user clarifying questions and follows a CLAUDE.md file kept in a second directory. Its options contain this line:

```ts
tools: ['Bash', 'Read', 'Edit']
```

**Comment 1: the list is strict.** The `tools` option, added in version 0.1.57, specifies the exact set of built-in tools available to the agent, and an array like this one is a strict allowlist. If the intent was "everything except a few tools", omit `tools`, which leaves all built-in tools available, and filter them with `disallowedTools`. The other forms are `tools: []`, which disables all built-in tools, and `tools: { type: 'preset', preset: 'claude_code' }`, which gives all default tools.

**Comment 2: the question tool is missing.** Support for the AskUserQuestion tool arrived in version 0.1.71. An app that uses the `tools` option has to name it in the list to enable it:

```ts
tools: ['Bash', 'Read', 'Edit', 'AskUserQuestion']
```

**Comment 3: the second CLAUDE.md needs an environment variable.** The patch passes the directory through the `additionalDirectories` option and stops there. Version 0.2.20 added loading of CLAUDE.md files from those directories, but it requires `CLAUDE_CODE_ADDITIONAL_DIRECTORIES_CLAUDE_MD=1` to be set in the `env` option. Please add it.

**Comment 4: the task system was opt-in.** The description also mentions the new task system. Version 0.2.19 added the environment variable `CLAUDE_CODE_ENABLE_TASKS` for it, and 0.2.20 listed it again. On those versions, opting in meant setting it to `true`. The two variables take different values: `1` for the CLAUDE.md variable and `true` for the task variable.